**If I move my agent to `claude-opus-5-6`, does the GitHub feature of Managed Agents become generally available, so I can drop the beta header?**

No. GitHub access in Claude Managed Agents is in beta on every model, so switching to `claude-opus-5-6` or any other supported model leaves its status unchanged. Requests still require the beta header `managed-agents-2026-04-01`.

A beta header gives access to experimental features and new model capabilities before they become part of the standard API. GitHub access here means mounting a repository in the session sandbox and connecting the GitHub MCP server for pull requests. The beta status is the same on the Claude API, Claude Platform on AWS, and Claude Models on Google Cloud (Anthropic managed).